The "no silent supplement" rule comes from the CLAUDE.md file of the regulatory-legal plugin in Anthropic's claude-for-legal repository. The plugin's policy-redraft skill, which proposes marked-up policy changes, tells Claude to apply it whenever the rule text it has been given is partial or ambiguous. Applying it means offering the user four options and then waiting: paste the full text, point at the primary source, run a web search with a verify tag, or stop.